**Full content mode and Managed Agents turn spans**

Full content is one of the two content modes of a Claude telemetry destination, the OTLP endpoint registered in the Console to receive Claude API spans. With it selected, each `anthropic.session.turn` span for a Managed Agents session carries `gen_ai.input.messages` and `gen_ai.output.messages`. The first turn of a thread (one agent's conversation in the session) additionally carries `gen_ai.system_instructions`. The `content_mode` setting on the SDK client does not influence API spans at all. API tracing is in beta, so these attributes can change between versions.